An application that needs both desktop control and browser control can list the two client toolsets in a single Claude API request, one entry apiece. Duplication is what triggers an `invalid_request_error`. That covers repeating a toolset's entry, and it covers a separate tool that takes the toolset's name: `browser` when `browser_toolset_20260801` is declared, or `computer` when `computer_toolset_20260801` is declared. A user-defined tool with such a name needs a different one before the matching toolset is added.